**"Flattening" in ASM documents**

"Flattening" is the term that the instrument-data-to-allotrope skill's field classification guide (Bio-Research plugin) uses for placing fields directly on a measurement document when they should be wrapped in nested structures. The guide calls it a common mistake in Allotrope Simple Model (ASM) output and marks nested document structure as critical. Flattening has two consequences: it breaks schema compliance and it loses semantic context. This record is flattened, because sample fields sit on the measurement:

```json
{
  "measurement identifier": "TEST_001",
  "sample identifier": "Sample_A",
  "location identifier": "A1",
  "absorbance": {"value": 0.5, "unit": "(unitless)"}
}
```